A data scientist experimenting in a notebook wants to see timing and token counts for each Claude call right under the cell, without opening a dashboard. An in-memory exporter fits, paired with the `anthropic` Python SDK's OpenTelemetry spans (beta). It collects finished spans, the timed records of each request, in a buffer she can read from Python.

```python
memory_exporter = InMemorySpanExporter()
provider.add_span_processor(SimpleSpanProcessor(memory_exporter))
trace.set_tracer_provider(provider)

# after a call to Claude
for span in memory_exporter.get_finished_spans():
    print(span.name, span.attributes)
memory_exporter.clear()
```

`get_finished_spans()` returns what has been collected, and `clear()` empties the buffer so the next cell shows only its own spans. If her team also has a backend, the same `TracerProvider` can carry a second processor, `BatchSpanProcessor(OTLPSpanExporter())`, so the spans reach both places.